**Q: The Claude Code self-hosted runner pins some git config for my hooks. How do I swap in my own value, and any gotchas?**

On v2.1.280 or later, export a `GIT_CONFIG_KEY_n`/`GIT_CONFIG_VALUE_n` pair for the same key in the runner's environment, and it replaces the runner's value in the `checkout` and `post-session` hooks. Number pairs from `0` and set `GIT_CONFIG_COUNT` to how many there are (the path below is an example):

```bash
export GIT_CONFIG_COUNT=1
export GIT_CONFIG_KEY_0=core.hooksPath
export GIT_CONFIG_VALUE_0=/etc/claude/git-hooks
```

The gotcha is the count. When the last pair it announces is missing, the runner ignores all of your pairs and logs a `[runner:warn]` line at startup. Self-hosted environments are in public beta on Team and Enterprise plans.